At checkout, a florist's website offers to write the greeting-card message with Claude. A shopper will not wait minutes for it, yet the same Java backend makes other, slower Claude calls that should keep their generous limit.

The Anthropic Java SDK lets a single call carry its own deadline. Build a `com.anthropic.core.RequestOptions` object with a timeout and hand it over as the second argument, after the request parameters:

```java
import com.anthropic.core.RequestOptions;
import com.anthropic.models.messages.Message;
import java.time.Duration;

Message message = client
    .messages()
    .create(params, RequestOptions.builder()
        .timeout(Duration.ofSeconds(30))
        .build());
```

The greeting-card request now times out after 30 seconds, while calls made without these options keep the client's default, which is 10 minutes for non-streaming requests unless the client was configured differently. Timeouts are retried automatically, up to two times by default.